**Objectives and Key Results in the metrics-review skill**

The metrics-review skill belongs to Anthropic's product-management plugin, published in the GitHub repository anthropics/knowledge-work-plugins. Among its goal-setting guidance is a definition of OKRs, short for Objectives and Key Results.

An Objective, as the skill defines it, is a qualitative and aspirational goal describing what a team wants to achieve. It should be inspiring and memorable, bound to a period of a quarter or a year, and directional rather than tied to a particular metric. A Key Result is the quantitative counterpart that shows whether the Objective was achieved. It is specific and measurable, and it has a time limit and a clear target.

The skill illustrates the pairing with this sample:

```
Objective: Make our product indispensable for daily workflows

Key Results:
- Increase DAU/MAU ratio from 0.35 to 0.50
- Increase D30 retention for new users from 40% to 55%
- 3 core workflows with >80% task completion rate
```

DAU/MAU is the fraction of monthly active users who come back daily, and D30 retention is the percentage of users who return after 30 days. Each Key Result in the sample measures an outcome, which the skill requires: Key Results should track user behavior or business results, not outputs such as features shipped or tasks completed.

On quantity, the skill advises restraint and calls 2-3 objectives with 2-4 Key Results each "plenty". On difficulty, it asks for OKRs that are ambitious but achievable and sets 70% completion as the target for stretch OKRs. It also says OKRs should be uncomfortable, and that a team confident of hitting every one has not been ambitious enough.